At a chain of veterinary clinics, an IT developer still invites new hires to Claude Enterprise and removes departing staff by hand, working from a weekly HR export. He wants a sync job to do it.

Admin API user management covers this, using an Enterprise Admin API key that holds the right scopes (the named permissions on a key). Two scopes concern members:

- `read:members` lets the job list and look up members and invites, and read roles along with their permissions.
- `write:members` lets it change member roles, remove members, create and withdraw invites, and sign members out everywhere. The sign-out action is in beta.

The job first compares the HR export with the current member list and then makes changes. Because `write:members` doesn't cover the read endpoints, the key needs both scopes. Only the primary owner can select them.